A retail shelf-audit app sends large store photos to Claude, asks where each price tag sits, and draws boxes on the original picture. Since oversized images get downscaled, the code converts the returned positions back to full size. After the upgrade from Claude Haiku 4.5 to Claude Haiku 5.5, the boxes land beside the tags, yet no call fails.

The conversion still uses the old image limits. Claude Haiku 4.5 uses the standard tier, which downscales images above 1,568 pixels on the long edge or 1,568 visual tokens. Claude Haiku 5.5 uses the high-resolution tier, which downscales above 2,576 pixels on the long edge or 4,784 visual tokens.

Code that rescales point or bounding-box coordinates must use Claude Haiku 5.5's own long-edge and visual-token limits. Any other limits can make the coordinates wrong with no error. The developer replaces both constants with 2,576 and 4,784.